A HubSpot portal can hold hundreds of contacts and still report `onboarded: false` through `get_user_details`, so that flag alone cannot show whether a portal is empty. The test is the count: zero contacts returned across every lifecycle stage means an empty portal, not a filtering mistake. On that result Claude is to report it in one line, avoid diagnosing lifecycle stages, and offer either HubSpot's setup through `manage_onboarding` with action `SET_GOAL` or the "No HubSpot?" path, where a pasted list or CSV export is scored. This rule is the empty portal check in lead-triage, from Anthropic's small-business plugin.